**Briefing: Claude Offerings for Government Teams and U.S. Schools**

**Purpose.** This briefing summarizes three Anthropic announcements relevant to government and school staff, with the conditions attached to each.

**Cyber defense.** Verified U.S. public sector security teams can use three models for cyber defense: Claude Mythos 5.2, Opus 5.5, and Sonnet 5.5. Access is through AWS GovCloud (US). Anthropic's headline for the announcement says that verified U.S. public sector cyber defenders can find and fix hidden vulnerabilities with Claude Mythos there. The offer is stated for security teams that are verified, in the United States, and in the public sector.

**Claude for Government.** Anthropic announced that Claude for Government was generally available. The same announcement covered two further items at a different stage: Claude Code CLI (the command-line interface for Claude Code) and Claude for Microsoft 365 were available in early access. General availability applied to Claude for Government, and early access applied to the other two.

**Schools and districts.** Claude for Teachers is available to U.S. K-12 (kindergarten through twelfth grade) schools and districts as an Enterprise offering. Qualifying organizations pay nothing for it through July 30, 2028. It comes with teaching skills grounded in learning science and a direct connection to academic standards in all 50 states.

**Conditions at a glance.**
- Claude Mythos 5.2, Opus 5.5, and Sonnet 5.5 for cyber defense: verified U.S. public sector security teams, in AWS GovCloud (US).
- Claude for Government: announced as generally available.
- Claude Code CLI and Claude for Microsoft 365: announced as early access.
- Claude for Teachers: free for qualifying organizations through July 30, 2028.